**`CLAUDE_GATEWAY_LOG_LEVEL`**

`CLAUDE_GATEWAY_LOG_LEVEL` is the environment variable that controls how verbose the Claude apps gateway's operational logs are. It accepts `debug`, `info`, `warn` or `error`, and the default is `info`. At `debug`, the gateway additionally logs the claim names in each id_token, the token that the identity provider issues at sign-in. That output helps when diagnosing the `groups_claim` setting. Audit events are separate from this variable and are always emitted, whatever the level.

```
CLAUDE_GATEWAY_LOG_LEVEL=debug claude gateway --config gateway.yaml
```